**Questions and answers: inside a local Claude Code or Cowork session under the HIPAA configuration**

These answers hold for a Claude Enterprise organization with the HIPAA configuration applied. The configuration extends the organization's Business Associate Agreement (BAA) with Anthropic to sessions that run on a member's own computer: Claude Code in the terminal, the Code tab of Claude Desktop, and Cowork in Claude Desktop. A covered feature may process protected health information (PHI).

*Can I talk to Claude instead of typing?*
Yes. Voice dictation, transcription, voice mode, and read-aloud are all available in these sessions, and the BAA covers all four.

*Can Claude control my screen?*
No. Computer use, where Claude controls the screen, is not available, and no setting turns it on. Screenshot capture into Cowork is unavailable as well.

*How do I view the app I'm building in the Code tab?*
Use the Preview pane, which still opens local development servers. The built-in browser itself is not available in either Cowork or the Code tab.

*Can an Owner enable Developer mode in Claude Desktop?*
No. Developer mode is not available while the configuration is applied.

*Is Claude Fable 5 usable with PHI?*
Yes, in local Claude Code and Cowork sessions. Claude Fable 5 is a Covered Model, one of the models that need 30-day data retention, and Covered Models are available and covered under the BAA.

*Why might Claude Fable 5 be unavailable in Claude Code?*
Check whether the organization has zero data retention (ZDR) for Claude Code. While it does, Covered Models aren't available in Claude Code unless Anthropic has expressly authorized it for that organization.